**Decision guide: picking a skill from MCP Connections - Automations.app**

MCP Connections - Automations.app is a Claude marketplace plugin from Automations.app whose skills concern MCP (Model Context Protocol) connections. The questions below match common situations to four of its skills, using the descriptions in the plugin's listing.

**Does an AI host need to be connected?** Use `mcp-agent-connection-plan`. Working from an authorized workspace connection, it prepares a connection plan that sets out the supported host configuration, the grant flow and a read-only test.

**Will a platform stand between an external server and other agents?** Use `mcp-gateway-mapping`. Its plan shows how an authorized platform can act as MCP host/client to the external server while offering downstream agents the capabilities that were explicitly approved. Credentials and server roles are not conflated in that plan.

**Is an OAuth authorization flow being designed or checked?** Use `mcp-oauth-connection-review`, which either plans or reviews the flow. It draws on resource metadata and authorization-server metadata, issuer/resource binding, PKCE and explicit account selection.

**Has something already failed?** Use `mcp-error-and-rate-limit-triage`. It diagnoses failed MCP connections and failed approved reads. The diagnosis rests on sanitized HTTP/JSON-RPC evidence, the protocol version, scopes, timeout, quota and bounded retry design.

Of these four, the first two produce plans, the third can plan or review, and the fourth diagnoses a failure after it has occurred.